**Sorry if this is basic! I can find the input and output price per million tokens, but my job will send requests in bulk and reuse a long prompt. Are those prices listed somewhere else?**

They are part of the full price list on the Claude Platform Pricing page, https://platform.claude.com/docs/en/about-claude/pricing, which includes batch discounts and prompt caching rates.

Bulk requests through the Batch API are 50% off. Reusing a prompt is prompt caching, and its read price differs by model: 2.5% of the base input price on Claude Fable 5.2, Mythos 5.2, Fable 5.1 and Mythos 5.1, 5% on Claude Opus 5.6, Opus 5.5, Sonnet 5.6 and Sonnet 5.5, and 10% otherwise. On Claude Mythos 5.1 (verified organizations only), $10 per million input tokens means $0.25 per million for cache reads.